Sam, a graphic design student, has been told to "know your limits" with AI but stares at a blank page when trying to write them down.

The Foundation Building exercise in Lesson 5 of Claude Academy's AI Fluency for Students supplies prompts for exploring values and boundaries. Working offline, learners think through:

- their core values around learning, integrity and achievement
- situations where they absolutely will not use AI, which the course calls "red lines"
- areas where AI support feels appropriate and beneficial
- how they want others to perceive their AI use
- what kind of professional they want to become

Sam can answer each in a line or two. A red line might be the concept sketches for a portfolio piece, while brainstorming project names might go under appropriate support. These notes feed into a personal policy for AI use.